Splitting an eval in two leaves fewer tasks on each side, and both sides must still hold enough tasks for the percentile chosen to measure a Claude API workload's latency. When that holds, one set is reserved for the closing measurement. When it does not, the closing measurement is a fresh pass over the tasks already used, a fact the report discloses. That closing measurement is the final re-run of a measured latency search.